**Q: Can commands in Claude Code's sandbox use a credential file without seeing the real secret? I work on both WSL and a Mac.**

On WSL, yes; on your Mac, no. Claude Code 2.1.221 (August 4, 2026) added `mode: "mask"` for sandbox credential files on Linux and WSL. Sandboxed commands read a sentinel copy, a stand-in for the real content, and the sandbox proxy substitutes the real value on egress, when traffic leaves the sandbox. The sentinel can replace the whole file, or only the spans captured by an `extract` regex. The exception is macOS: file masking there falls back to `deny`, so the same `mode: "mask"` entry doesn't give you sentinel substitution on the Mac.